**Q: Plate readers with native parsers in instrument-data-to-allotrope: enum names and file types?**

This skill, in the Bio-Research plugin of Anthropic's knowledge-work-plugins repository, lists nine plate reader entries (multi-mode, absorbance, fluorescence) with native parsers in the allotropy library. Each has a value in allotropy's `Vendor` enum, which identifies the instrument in code:

| Instrument | Vendor enum | File types |
|---|---|---|
| Molecular Devices SoftMax Pro | `MOLDEV_SOFTMAX_PRO` | .txt |
| PerkinElmer EnVision | `PERKIN_ELMER_ENVISION` | .csv |
| Agilent Gen5 (BioTek) | `AGILENT_GEN5` | .xlsx |
| Agilent Gen5 Image | `AGILENT_GEN5_IMAGE` | .xlsx |
| BMG MARS (CLARIOstar) | `BMG_MARS` | .csv, .txt |
| BMG LabTech Smart Control | `BMG_LABTECH_SMART_CONTROL` | .csv |
| Thermo SkanIt | `THERMO_SKANIT` | .xlsx |
| Revvity Kaleido | `REVVITY_KALEIDO` | .csv |
| Tecan Magellan | `TECAN_MAGELLAN` | .xlsx |